**Calling Remove Federation Rule Workspace with curl**

Remove Federation Rule Workspace disables a workload identity federation rule for a workspace in the Claude API. A curl call looks like this:

```bash
curl https://api.anthropic.com/v1/organizations/federation_rules/$FEDERATION_RULE_ID/workspaces/$WORKSPACE_ID \
    -X DELETE \
    -H 'anthropic-version: 2026-10-21' \
    -H "Authorization: Bearer $ANTHROPIC_API_KEY"
```

Despite the variable name `ANTHROPIC_API_KEY`, the Bearer value must be an OAuth access token with the `org:admin` scope. An Admin API key is not accepted.